A developer for an online music school wants a waiting page where students can check their setup and see their devices before a lesson begins. No call exists yet, so she wonders what she can use at that point.

The Zoom plugin's navigation guide for the Zoom Video SDK for Web lists static members of the `ZoomVideo` module for use before a session:

- `checkSystemRequirements()` returns `MediaCompatibility`.
- `checkFeatureRequirements()` returns `SupportFeatures`.
- `getDevices(skip?)` returns `Promise<MediaDeviceInfo[]>`.
- `createLocalVideoTrack(id?)` returns a `LocalVideoTrack`, and `createLocalAudioTrack(id?)` returns a `LocalAudioTrack`.
- `preloadDependentAssets(path)` returns `void`.
- `createClient()` returns the singleton `VideoClient`, and `destroyClient()` returns `Promise<void>`.
- `VERSION` is a string.

A question mark marks an optional argument. She calls these members on the module itself:

```js
const compatibility = ZoomVideo.checkSystemRequirements();
const client = ZoomVideo.createClient();
```